**`file_id`: stable bytes, same token cost**

A `file_id` from the Files API addresses one problem under preserved thinking on the Claude API: content whose bytes would otherwise differ from turn to turn, for example a URL that is fetched again or an upload that is encoded again. Such drift is an edit, and on models such as Claude Fable 5.2 and Opus 5.5 an edit invalidates later thinking blocks. The reference leaves an image's token cost unchanged, so it cannot serve as an image cap.